**Relabeling a box on the system diagram**

The system diagram for a furniture assembly helper shows user questions flowing into a box labeled "AWS processes this". The app is leaving Amazon Bedrock for Claude Platform on AWS, and since both are reached through an AWS account, the developer assumes the label can stay.

It has to change, because the data processor is different on the two platforms:

- **Amazon Bedrock:** AWS is the data processor, and Anthropic does not retain inference inputs or outputs.
- **Claude Platform on AWS:** Anthropic handles inference data as an independent data processor.

After the move, the box for prompts and responses should name Anthropic. AWS still appears on the diagram, processing billing and identity metadata under the marketplace model. Retention on Claude Platform on AWS follows the first-party Claude API policy.